# Look-Alikes: Pairs That Are Easy to Confuse When Tuning a Claude App on an Eval

Eval hill-climbing, the cycle of changing a Claude-powered app and rerunning a fixed eval, produces situations that look the same on a dashboard or in a diff but call for different handling.

**A wide patch and a bundle.** Both touch several files. A wide patch applies one hypothesis about why cases fail, and it is allowed under the "one idea per round" rule however many places it edits. A bundle stacks unrelated edits. If the bundle helps, the useful part is unknown, and if it hurts, so is the part to revert.

**A focused change and a change too small to see.** Both are modest diffs. The second has a best-case gain inside the noise floor, the score variation that chance alone produces. Whether it is kept or reverted is mostly luck, and a series of such changes uses up full eval passes without teaching anything.

**A zero and another zero.** A safety refusal, a harness-killed attempt and a wrong answer may all score 0. The refusal is not a capability failure, and the killed attempt is neither of the other two. Recording a class per attempt (refusal, harness-or-serving error, timeout or genuine failure) keeps them apart, and refusal-zeros get their own line in the report, separate from capability-zeros.

**An explained gain and an unexplained gain.** Both raise the score. The explained gain points to a behavior: particular cases flipped in the traces, or the mechanism under tuning engaged more or less often. The unexplained one could just as well be noise or a measurement artifact, and it deserves distrust.